Two teams at a bike-share company both say they "run Claude on Google Cloud." The repairs team follows its agent sessions step by step in a monitoring dashboard. The rider-support team wants the same view for an agent it is planning and assumes it is already covered.

That depends on which offering the team uses, because the two differ in OpenTelemetry support. OpenTelemetry tracing records each request as a trace made of spans, the single steps such as a model request or a tool use. Claude Models on Google Cloud (Anthropic managed) supports tracing for the Messages API and for Managed Agents. Claude Models on Google Cloud (Google managed) lists support for the Messages API only. Wherever tracing is available, it covers all models. For traced Managed Agents sessions on Google Cloud, rider support needs the Anthropic managed offering.